At least one subscribed event must arrive over a connected WebSocket for a Zoom WebSockets integration to pass the second of three fast tests. The first test is a successful access token request with a JSON response, and the third is a forced disconnect, after which the reconnect path has to work. The "WebSockets 5-Minute Preflight Runbook", included in the partner-built Zoom plugin for Claude in anthropics/knowledge-work-plugins, calls these tests "Quick Probes".